**Creating a key for the MCP Inspector's file store**

Without a key, the MCP Inspector leaves its secrets file unencrypted, since encryption is something you turn on. Produce a random key instead of inventing a passphrase, for instance with `(umask 077 && openssl rand -base64 32 > ~/.config/mcp-inspector/secret-key)`. Never place it in a repository, alongside the secrets file, or with that file's backups. Once a key is supplied through `MCP_INSPECTOR_SECRET_KEY_FILE` (preferred) or `MCP_INSPECTOR_SECRET_KEY`, every write draws a fresh random salt, scrypt stretches the passphrase against it, and the file is encrypted with AES-256-GCM.